City council meetings run for hours, and a local news site sends each full transcript to the Claude API for a summary. The transcripts often exceed 20k tokens. Twice now, a summary has credited a council member with a position that appears nowhere in the text.

For tasks involving long documents, meaning more than 20k tokens, ask Claude to extract word-for-word quotes first and perform the task afterward. The quotes ground the response in the actual text, which reduces hallucinations (statements that are incorrect or inconsistent with the provided context).

```text
<transcript>
{{TRANSCRIPT}}
</transcript>

First, extract word-for-word quotes about the parking proposal. Then summarize each member's position using those quotes.
```

Quote extraction makes these errors rarer but cannot rule them out, so an editor should still confirm anything critical before it is published.